A market research firm lets an agent coordinate other agents to survey competitors. Its finance lead wants to know the worst case after the upgrade: could one broad question from an analyst fan out into far more work than anyone requested?

It could. Dynamic workflows are on by default in self-hosted Claude Managed Agents 0.20.0, and a single workflow run can start up to 1,000 agents. Nobody has to ask for the run, either. An agent whose `multiagent` type is `multiagent_20261001` can start one unprompted.

The firm should check which of its agents have that `multiagent` type. If it leaves workflows on, it needs to limit what a run spends. It can also turn them off by setting the server setting `workflows.enabled` to `false`, under `server.config` in the server values file on Kubernetes or in `compose.config.yaml` on Docker Compose.